A document-translation bureau splits large manuals into chunks before sending them to Claude, and the size of each chunk comes from a constants file. Whenever the team tries a different model, someone has to copy the new numbers into that file by hand, and twice a stale value has slipped into production.

Claude Platform has a way to fetch this information from code: the Models API. It lets a program query a model's limits and capabilities, so the chunking logic can ask about Claude Opus 5.6 (`claude-opus-5-6`), or whichever Claude model is configured, instead of trusting a hand-copied figure. For Claude Opus 5.6, the published limits are a 1M-token context window and 128K tokens of max output. The reference for the Models API list endpoint, at https://platform.claude.com/docs/en/api/models/list, is where the developer finds how to make the query.